Picture a chat assistant built on Claude Managed Agents that has just started a long-running tool call. By default the agent halts there, and a new message from the user gets no reply until the call has a result. There is a way to let it respond and make progress on other tasks in the meantime, with the trade-off that runtime and token cost can go up. The feature is called async tools, and a session has it only if it was created with it.